Some patterns in the Anthropic SDK for Python may look like review issues but are meant to pass without comment. A docstring's example code may contain `from anthropic`. An `__init__` docstring may carry an `Args:` block duplicating that of its async twin's `__init__`. A platform client's `copy()` may omit a constructor argument, provided `__init__` uses it only to derive another argument like `base_url`. All three are on the repository-specific "Don't report these" list in REVIEW.md of anthropics/anthropic-sdk-python.